Tomasz, a freelance architect, keeps his Drive carefully organized. He is happy for Claude to look through his project notes, but he wants a say before any new file appears or anything gets shared with a client.

With the Google Drive connector, looking and changing are handled differently. By default, once it's connected, Claude searches and reads his files without asking. Approving each change, such as creating a file or sharing one that Claude created, depends on three settings, and Tomasz should check them before he asks for a change:

- **Permission mode**, if his message box has it, should be **Manual**.
- **Tool permissions**, on the Google Drive connector's page, should show **Needs approval** for tools that make changes.
- Any scheduled task that uses Google Drive should be set to **Manual**, because each task has its own approval mode.